**A conversation about installing thirty Agent Skills**

Priya and Tomas are building an assistant on claude-opus-5-5. They are discussing Agent Skills, which are directories of instructions, code and reference materials that Claude loads when relevant.

**Tomas:** You want thirty Skills installed. Won't that fill the context before the user types anything?

**Priya:** No. Skills live on a filesystem, which allows progressive disclosure: information loads in stages as it's needed, and context isn't consumed upfront. A Skill can hold three types of content, and each arrives at a different moment.

**Tomas:** Something must load first, or Claude wouldn't know the Skills exist.

**Priya:** That's Level 1, the metadata. Claude reads each Skill's `name` and `description` from its YAML frontmatter at startup and includes them in the system prompt. Until a Skill is triggered, those two fields are all that it occupies, so installing many carries no context penalty.

**Tomas:** Then how does Claude pick among thirty?

**Priya:** It matches the request against each `description`. That field has to say what the Skill does and also when to use it. "Handles invoices" isn't enough. "Extract line items from invoices. Use when the user uploads or mentions an invoice" covers both.

**Tomas:** Why not write one huge Skill?

**Priya:** Composition is one of the key benefits: Skills can be combined for complex, multistep tasks. The other two are specializing Claude for domain-specific work and cutting repetition, since we create each Skill once and Claude uses it automatically.